**Q: My admin says Microsoft 365 is set up for us. A coworker told me to look under Customize, but I can't find it. Where do I go?**

Your coworker may be on an earlier version. After an administrator saves the **Microsoft 365** card in Claude for Government, **Microsoft 365** appears in Claude Desktop under **Plugins > Connectors**; earlier versions show it under **Customize > Connectors**. It arrives the next time Claude Desktop starts or you sign in to Claude for Government.

Select **Connect** and sign in with your Microsoft work account. On a device that meets the requirements for brokered sign-in, the path where the operating system manages your work account, the system's account picker opens. Otherwise, sign-in opens in your default browser.